# Republishing an earlier archive as a new version, step by step

A Claude Enterprise team wants the files of version `pluginver_01Km7tL4pR9xF5sU2zV3jP6q` of its Sales Toolkit plugin to appear again as a new entry in the version history. The plugin is organization-owned and lives in a `manual` marketplace, which is the case where the Plugins API accepts a downloaded archive back without changes. The Enterprise Admin API key needs `read:plugins` for the download and `write:plugins` for the upload. The code uses the Python SDK.

```python
import zipfile
import anthropic

client = anthropic.Anthropic()

plugin_id = "plugin_01Hq3vX8kZcN2mB7pR4tY9wL"
version_id = "pluginver_01Km7tL4pR9xF5sU2zV3jP6q"
path = f"{plugin_id}_{version_id}.zip"

with client.organization.plugins.versions.with_streaming_response.download(
    version_id,
    plugin_id=plugin_id,
) as response:
    response.stream_to_file(path)

with zipfile.ZipFile(path) as z:
    print(z.namelist())

with open(path, "rb") as archive:
    new_version = client.organization.plugins.versions.create(
        plugin_id,
        files=[archive],
        release_notes="Republishes an earlier archive.",
    )
print(new_version.id)
```

1. The download calls `GET /v1/organizations/plugins/{plugin_id}/versions/{version}/content`, which returns `application/zip` and needs a real version ID. `latest` does not work on this path.
2. The file name combines both IDs. The name suggested in `Content-Disposition` comes from the plugin's name, so it is not unique.
3. Opening the zip is the completeness test. A truncated transfer may still report `200`, and the response gives no archive size to compare against.
4. The upload succeeds only if the archive meets today's upload requirements.

A successful download says nothing about the content scan, because the API returns an archive whatever its scan result. If the plugin is not pinned, the new version is normally served as soon as it is stored, and members can lose the plugin when content scanning is on. A pinned plugin stores the version without serving it until someone chooses it.